**Scribe Transcription Pipeline (Zoom plugin for Claude)**

The Scribe Transcription Pipeline is a use case in the partner-built Zoom plugin for Claude, which is kept in the GitHub repository anthropics/knowledge-work-plugins. It explains when to use Zoom AI Services Scribe and sets conditions on both ends of the job. The input must already be a file or a storage object, and the desired output should be a transcript JSON payload or transcript files. The use case is stored at `partner-built/zoom-plugin/skills/general/use-cases/scribe-transcription-pipeline.md`.